Claude Desktop, Anthropic's desktop app for Claude, has a minimum operating system version on each platform that it supports:

- **macOS:** macOS 13 (Ventura) or higher.
- **Windows:** Windows 10 or higher.
- **Linux (beta):** Ubuntu 22.04 LTS or later, or Debian 12 (bookworm) or later, on an x64 or arm64 processor.

A computer running an older release than these, such as a Mac on a version before Ventura, falls outside the system requirements.